**Q: I saw something from Anthropic about nonprofits going "beyond chat" with Claude. What is it, and can I still watch it?**

That is "Claude for Nonprofits: Moving Your Workflow Beyond Chat," an Anthropic webinar. It is available on demand, so it can be watched after the original event. It was presented as a live, hands-on session on what comes after chatting with Claude, covering three features: Projects, Skills and Connectors. Each is shown on real nonprofit workflows so that viewers can see exactly what changes at each step. The featured speaker is Melissa Heinz of Beneficial Deployments at Anthropic.